Before pitching a footwear client, a strategist wants to see what a rival brand is advertising now and which ads are on top across brands.

Spy Brands, the `spy` command group in the QuickDesign CLI (`@quickdesign/cli`), queries a competitor ad library. She finds the brand, then lists its ads:

```bash
quickdesign spy brands --search "Kizik" --human
quickdesign spy brand-ads <brand-id> --status active --sort most_impressions --limit 5
```

The full group works as follows. `brands [--search] [--limit]` lists or searches brands, and `search <query>` is a convenience alias for brand search. `brand <brandId>` fetches one brand. `brand-ads <brandId> [--status] [--sort] [--limit]` lists one brand's ads. `best-ads [--limit] [--category-id] [--status]` returns top ads across brands, which answers her second question. `trending` shows the trending feed, and `for-you` shows a personalized feed that requires authentication.